**Putting a name on the awkward pause**

Players in a cooking-themed mobile game chat with a chef character powered by Claude. Reviews say the chef "takes forever to answer," and the developer needs something measurable to put in the bug tracker.

The measure is latency. For generative AI and large language models, latency is the time the model takes to respond to a given prompt, that is, the delay between submitting the prompt and receiving the generated output. The developer can note when the game submits a player's line and when the output comes back, and track the gap.

Lower latency means faster responses, so the number to aim for is a smaller one. It is crucial for chatbots, real-time applications and interactive experiences, and a talking game character belongs in that group.